**Q: Why does "Deployed to staging." come back before my release note draft? I expected the Claude Managed Agents async tools example (beta, Python SDK, `claude-opus-5-6`) to show the draft while the deploy was still going.**

The fake deploy is quick. It sleeps for only 2 seconds, so it can finish before the agent has written the draft. Lengthen the sleep to 60 seconds so the draft has time to arrive first:

```python
def run_deploy(tool_input: dict[str, object]) -> str:
    time.sleep(60)  # was 2
    if "branch" not in tool_input:
        raise ValueError("branch is required")
    return "Deployed to staging."
```

Then create a new session with async tools turned on, put its `sesn_` ID in `session_id`, and rerun the program. The rerun should use that new session rather than the earlier one.